**A deadline that can follow the end of a Claude batch**

Letting ended batch output wait until the next working day is risky for one kind of result. A turn may have paused before finishing, and its resumption token can expire shortly after the Message Batch ends. The result type still reads `succeeded`, so the pause has to be detected with a deliberate check, followed quickly by resuming the turn. This situation arises in the Message Batches API when you use Resumable Messages.